**Q: Our MES export is often weeks behind the ERP. Will the Claude for Manufacturing consolidation skill just join them and let me sort out the mess afterwards?**

No. Step 2 of the data-consolidate skill is a freshness check. Claude records the last refresh timestamp of every data source and the date window each one covers, and shows you those before any joining and before any figure. If the windows do not overlap meaningfully, it refuses to join and says so plainly, because the result would be a dataset full of manufactured mismatches. The skill regards a stale export as the normal failure here, not the exotic one. The underlying rule is in the plugin's `shared/absent-is-not-zero.md`.